`docker compose exec -T postgres` runs both halves of the backup load in a Docker Compose restore of self-hosted Claude Managed Agents: creating the second database and filling it.

```bash
docker compose exec -T postgres sh -c 'psql -U "$POSTGRES_USER" -d postgres \
    -c "DROP DATABASE IF EXISTS ${POSTGRES_DB}_restored" -c "CREATE DATABASE ${POSTGRES_DB}_restored"' \
  && age -d -i cma-backup.agekey cma_server-<old-version>.dump.age \
  | docker compose exec -T postgres sh -c 'pg_restore -U "$POSTGRES_USER" -d "${POSTGRES_DB}_restored" --no-owner --exit-on-error'
```

Leave `$POSTGRES_USER` and `$POSTGRES_DB` as written, because the container sets them. A successful load prints `DROP DATABASE` and `CREATE DATABASE` with no error after them. If an error appears, fix its cause and run the command again.